The browser use tool on Claude Platform puts Claude in contact with live webpages, which it both reads and acts on. Two security consequences follow. Everything a page supplies is untrusted input, and the actions Claude takes in the browser can have real effects. Review the tool's security considerations before you deploy an application that uses it.